# Four mistaken beliefs about MCP tunnels behind a forward proxy

These corrections apply to Claude Enterprise MCP tunnels whose tunnel client, the stack component that connects to Anthropic, is being moved behind a network's HTTP forward proxy.

**"The log shows `relay authenticated`, so traffic goes through the forward proxy."** Not necessarily. A tunnel client that never received the forward proxy's address connects straight to Anthropic and passes the log check anyway. It drops its connection later, when the egress policy or the network team closes the direct route. On Helm, run the `doctor` command on every gateway pod before you take the direct route out of the chart's egress policy:

```bash
kubectl -n mcp-tunnel exec <pod> -c tunnel-client -- \
  /tunnel-client doctor --config /etc/tunnel-client/config/tunnel-client-config.yaml
```

Replace `<pod>` with the pod's name, and replace `mcp-tunnel` if your install has another name.

**"Cleanup means emptying `networkPolicy.egress.mcpServers`."** On a running Helm stack where the forward proxy was added to that list as a temporary entry, finishing the egress policy removes that one entry and nothing else. The other entries stay, and the removal waits until each pod is shown to use the forward proxy.

**"The Docker Compose check runs from anywhere."** It belongs in the install's deployment directory:

```bash
docker compose logs tunnel-client | grep -E "relay authenticated|at capacity"
```

**"A clean log ends the verification."** One step remains on Helm and on Docker Compose alike. After the tunnel client's log looks right, test the tunnel with a tool call.